Three things have to line up for a usage or cost query on Claude Models on Google Cloud (Anthropic managed), whether it targets the beta analytics endpoints or the legacy `GET /v1/organizations/usage_report/messages` report. The request goes through the organization-level base URL, it authenticates with Google Cloud credentials, and the caller holds the needed permissions. Among predefined roles, just one grants those permissions: `roles/claude.admin`.